**Adding handler code to an MCP App that loads the SDK from a CDN**

A developer whose MCP App view already gets the MCP Apps SDK from a CDN may copy in code that sets `onlisttools` and `oncalltool`, the handlers that list and run the tools Claude can call in the open app. One line of such code should not be carried over: `import { App } from "@modelcontextprotocol/ext-apps"`, which imports the package by a name that a browser can't resolve. What the view keeps in its place is the CDN import that it already has.